**Briefing for people who read the morning plant pulse**

The morning-plant-pulse skill in the Claude for Manufacturing plugin produces the pages a plant's morning meeting works from. Four of its rules affect how those pages should be read.

**"Updated" has a strict meaning.** The skill tells Claude to use the word only when the publish returned a URL during that run, as in: "Updated **Fairview: Operations Command Center**, `<url>`. Private to you until you share it." Claiming an update without such a URL would tell the meeting to trust a page nobody rebuilt. The words "shared," "scheduled" and "posted" are ruled out, since the dashboard stays private until the user shares it and the pulse never does the sharing.

**One skill publishes the Operations dashboard.** That skill is the pulse. Running `daily-production-report` by itself, or Chain 4, offers a page in the conversation instead, because two dashboards showing the same numbers lead to arguments over which is correct.

**The short Operations page is a separate page.** It never replaces the dashboard. The script `render_short.py` renders it after the publish so that it can link to the dashboard, and saves it as `operations-short-<site>-<day>.html`. The script checks its own output. If the check fails, nothing is written and the reply reports that.

**Provisional figures wait on the reader.** Where plan and output spell a part differently, the row is neither dropped nor silently joined. The variance is labelled provisional, both spellings appear verbatim, and each normalization is listed as "proposed, awaiting approval." Every overnight run rebuilds the dataset, so an approval carries to the next night through the profile's `### Approved normalizations` list, whose entries are used as they stand.